A Claude Code install can complete and still leave you unable to start `claude`. On Windows, first ask whether the trouble started right after a Claude Code update; in that case, restore `claude.exe` from its backup. In every other case, check your PATH and fix it. You can recognize this situation by its message: PowerShell says `claude : The term 'claude' is not recognized as the name of a cmdlet`, CMD says `'claude' is not recognized as an internal or external command`, Linux shows `bash: claude: command not found`, and macOS shows `zsh: command not found: claude`.